**Q: I'm putting together a timeline of Claude launches. I have Artifacts arriving some time after Claude 3.5 Sonnet. Is that order right?**

Put them on the same day. The Claude 3.5 Sonnet model and the Artifacts feature both became available on June 20, 2024, so neither one came before the other on your timeline.

That shared date appears in the evaluation output of the Claude Cookbook's "Retrieval augmented generation" guide, published July 2, 2024. In the guide's recorded run, the reference answer and the answer generated by Claude 3 Haiku agreed on June 20, 2024 for both launches, and the judge model marked the generated answer correct.